**Q: Our team accesses Claude through Microsoft Foundry. Can we use Opus 5.6 there, and does it matter which hosting choice we make?**

You can, and the choice matters. Microsoft Foundry is one of the platforms that offers Claude Opus 5.6, but the model requires the hosting option named **Hosted on Anthropic**. Select that option when you want to run Opus 5.6 on Foundry. The model ID on Foundry is `claude-opus-5-6`, identical to the one used on the Claude API. Since Foundry is a cloud platform, also check the model-specific data retention requirements for Claude Opus 5.6 before you start.